**Our MCP server identifies clients with a Client ID Metadata Document, not Dynamic Client Registration. I figured Claude Code can't handle that without special setup. Can it?**

It can. Claude Code supports MCP servers that use a Client ID Metadata Document (CIMD) in place of Dynamic Client Registration, and it discovers those servers automatically. Manual work comes in only when that automatic discovery fails. In that case, first register an OAuth app through the server's developer portal, then hand Claude Code the resulting credentials at the moment you add the server, for example through the `--client-id` and `--client-secret` flags of `claude mcp add` on an HTTP or SSE server.